# Decision guide: which element should a Claude Code mod draw?

Every part of a Claude Code mod's interface is an element: text, a box, a button, a field, or one of the few that format content such as Markdown, code and diffs on the mod's behalf. Start from what needs to appear on screen.

**Words.** Three elements cover this case, and the choice depends on where the formatting comes from.

- The mod controls the look: use `Text`.
- The content is formatted already: use `Markdown`.
- The content is a URL: use `Link`.

**Source code or a change to it.** Use `Code`.

**Several elements that need a layout.** Use `Box` to arrange them.

**Something the user presses, types or chooses.** Pick among `Button`, `Input` and `Select`, the three elements that take input.

**A picture.** The drawing elements are `Raster`, `Svg`, `Image` and `Client`.

If the answer was `Text`, the next choice is the style. The string goes in `children`, and each style is a prop. Six props are switched on with `true`: `bold`, `italic`, `underline`, `strikethrough`, `dimColor` and `inverse`. Two take a color value: `color` and `backgroundColor`. In JavaScript:

```javascript
Text({ underline: true, children: ['underline'] })
Text({ color: 'red', children: ['text'] })
Text({ backgroundColor: 'blue', children: ['text'] })
```

As an example, a mod that shows a red warning line of its own wording would reach for `Text` with `color: 'red'`, while a mod that displays release notes already written with headings and lists would reach for `Markdown`.